**Building, running and cleaning a v1 TypeScript MCP server**

To compile the server, the command is `tsc`, stored as the `build` script. Running the compiled output uses `node dist/index.js`, stored as `start`. During development, `tsx watch src/index.ts` is available as `dev`, and removing build output is `rm -rf dist`, stored as `clean`. Those four scripts come from the package.json template in the Node/TypeScript MCP Server Implementation Guide, a file of the mcp-builder skill in Anthropic's anthropics/skills repository that applies to existing projects on v1 of the MCP TypeScript SDK.